**The Google Cloud Storage handoff in EFS**

The handoff to a customer who holds a Google Cloud Storage bucket for Enterprise Frontier Safeguards (EFS) on Claude Platform has three parts:

1. The Cloud Storage setup steps.
2. The Terraform file.
3. Two `terraform` commands from the Claude Console, which carry the customer's user profile ID.

Tell the customer to do only the Google Cloud steps, using the file and commands that you supplied. The other steps are yours, and so are any failures that the customer brings back.